**Sharing an example with Claude without adding it to project knowledge**

Sometimes a user working in a Claude project needs Claude to see a sample or a piece of background for the chat at hand, but doesn't want it among the documents that inform every chat in the project. Keeping the knowledge base uncluttered in that case is simple: the user uploads the file directly in the conversation. An in-conversation upload remains apart from project knowledge.